**AIA and PIA compared in the ai-governance-legal plugin**

The `aia-generation` skill in Anthropic's anthropics/claude-for-legal repository draws a line between an AI impact assessment (AIA) and a privacy impact assessment (PIA).

| | AIA | PIA |
|---|---|---|
| Question asked | Is the AI system designed and deployed responsibly? | Is personal data handled lawfully? |
| Role in `aia-generation` | The skill writes it. | The skill can raise a handoff flag for it. |

According to the skill, the two assessments often need to happen in parallel, and they are not substitutes. Completing one therefore does not remove the need for the other.

The AIA's scope shows the difference. The skill calls it a documented decision rather than a form, and expects it to state what the system does, how it reaches its outputs, who is affected if it is wrong, what the oversight is, and whether deployment is okay. These questions concern the design and use of the system rather than only the lawfulness of data handling.

Personal data still matters to the AIA. Whether the AI processes personal data about individuals is one of five checks that the skill makes, alongside the company's own trigger criteria, when deciding if an assessment is needed at all.

The connection between the two reviews appears in the skill's output, which has three parts: the assessment document, a list of conditions, and handoff flags. One flag points to a privacy PIA, and the other points to vendor review if that is needed.